The analysis framework in the user-research skill of Anthropic's Design plugin (knowledge-work-plugins repository) consists of four techniques. Affinity mapping groups observations into themes. An impact/effort matrix prioritizes findings. Journey mapping visualizes the user experience over time. Jobs to be done is used to understand what users are hiring the product to do.